# How to remove the `multiagent` block from a Managed Agents agent, by SDK language

Claude Managed Agents is in beta and uses the `managed-agents-2026-04-01` header. An agent's `multiagent` block configures delegation to other agents through subagents or dynamic workflows. Leaving the field out of an update preserves it, so removal needs an explicit null. In raw JSON that is `"multiagent": null`.

| Language | What to pass in the update |
| --- | --- |
| Python | `multiagent=None` |
| TypeScript | `multiagent: null` |
| Ruby | `multiagent: nil` |
| Java | `.multiagent(Optional.empty())` |
| C# | `Multiagent = null` |
| Rust | `.multiagent(Nullable::Null)` |
| Go | `Multiagent: param.NullStruct[anthropic.BetaManagedAgentsMultiagentParamsUnion]()` |
| PHP | `requestOptions: ['extraBodyParams' => ['multiagent' => null]]` |

Go and PHP need the most care. Go builds the null with `param.NullStruct`, and PHP sends it through `extraBodyParams` in the request options.

A Python call that clears the block looks like this:

```python
updated_agent = client.beta.agents.update(
    agent.id,
    version=agent.version,
    multiagent=None,
)

print(f"New version: {updated_agent.version}")
```

Check where the null sits before sending. At the top level, as above, it wipes the whole block. Placed on a single setting within the block, it only returns that setting to its default. For example, nulling `workflows` inside a `multiagent_20261001` block leaves dynamic workflows turned on, since on is their default state.

The returned version number tells you whether anything changed. A new agent version is produced only when the configuration differs from the current one. If the update amounts to no change, the API creates nothing and hands back the existing version.